**Q: Planning ahead here. If I put the Deny for long-term Amazon Bedrock bearer tokens directly on each IAM user we have today, are we covered going forward?**

Only for those users. A policy that denies `CallWithBearerToken` for `LONG_TERM` tokens, when attached to one IAM user, blocks that user's tokens and nobody else's. The gap comes from how the Amazon Bedrock console works: it creates a new IAM user for every long-term token (Amazon Bedrock API key) it generates. A token generated there next week belongs to an IAM user that doesn't exist yet and won't carry your policy, so the block misses it. For coverage that includes new users, attach the policy as a service control policy (SCP) to a member account in AWS Organizations.